**Allow this version for MCP skills**

**Allow this version** is an option that the Claude Code terminal may show on the prompt for loading an MCP skill, which is a skill provided by an MCP server (Claude Code v2.1.331 or later). Selecting it skips both the prompt and the auto mode classifier until the skill's files change. The approval exists as a rule, and deleting that rule in `/permissions` removes it. Plan mode is an exception, since it can show the prompt for allowed versions too.